**Q: I keep printing `message_batch.processing_status` in a `while` loop after creating a Claude batch in Python. Is that how I wait for it to finish?**

Not quite, because `message_batch` is the object you got back at creation. To see the current state of a batch in the Message Batches API, fetch it again on each pass with `client.messages.batches.retrieve`, and stop when `processing_status` equals `"ended"`. Sleep between calls, for example for 60 seconds:

```python
import time

while True:
    batch = client.messages.batches.retrieve(message_batch.id)
    if batch.processing_status == "ended":
        break
    time.sleep(60)
```

In this Anthropic Python SDK snippet, `client` is an `anthropic.Anthropic()` instance and `message_batch` is the value returned by `client.messages.batches.create`. The status check reads the freshly retrieved `batch` each time.